"Inclusive Language" is one of the terminology management headings in the brand-review skill, which belongs to the marketing plugin in Anthropic's knowledge-work-plugins repository. Among its instructions, it says to use gender-neutral language, with they/them for unknown individuals. It also says to use person-first language where appropriate and to avoid culturally specific idioms that may not translate.